Priya leads a small backend team whose application data lives in Couchbase. Her developers want Claude to work with that database, and before approving anything she asks who stands behind the add-on and what kind of thing it is.

The Couchbase plugin in the Claude plugin marketplace, at https://claude.com/marketplace/plugins/couchbase, answers both questions. Its listing describes it as the "Official Couchbase plugin (MCP Server + Skills)." The parenthesis names its two parts. One is the Couchbase MCP server, through which the plugin's work is grounded in a real Couchbase cluster. The other is a set of skills, each written for one kind of task: data modeling, server setup, natural-language querying and query optimization.

Priya can therefore tell her team that the plugin is presented as official and that it bundles the server and the skills together. The listing has an "Add to Claude" link for adding it.